A furniture workshop's release pipeline validates each vault credential before shipping its quoting agent. After the team adds a credential for a timber-pricing tool, the pipeline stops on a `400` error, although the older OAuth credentials pass.

The new credential has the type `wag`. It belongs to workload authorization grants, the beta feature of self-hosted Claude Managed Agents in which the server gets an OAuth access token for the agent. The validation endpoint for OAuth credentials can't test this type, so it returns `400`, and that response tells nothing about whether the grant works.

The pipeline should skip that endpoint for `wag` credentials. Grants are checked with session tests: the first starts a session with only the credential's vault, asks for an MCP tool, and requires an `agent.mcp_tool_result` event with the tool's answer.